A clinical trial protocol has to record how the investigational product and the control product are formulated, what they look like, how they are packaged and labeled as supplied, and who manufactures them. Writers can usually find this in the Investigator's Brochure (IB), a package insert or device labeling. In the NIH-FDA Phase 2 and 3 IND/IDE protocol template, shipped with the clinical-trial-protocol skill in Anthropic's anthropics/healthcare repository on GitHub, these details go under Section 6.2.2, titled "Formulation, Appearance, Packaging, and Labeling."